**What will I actually be able to do after finishing AI Fluency for Scientists?**

The Claude Academy course AI Fluency for Scientists (beta) names three abilities you should have by the end. First, you learn to get help analyzing sensitive data without sharing the data itself. Second, you learn to ask for answers you can check, meaning answers that show the code, the assumptions and the sources behind them. Third, you learn to hand off a whole workflow to an AI and to test whether the result can be trusted.